**TypeScript, both Claude toolsets, one runner. How do I make sure cleanup happens when the loop throws?**

Wrap the runner in `try` and close both instances in `finally`. In this example for the beta browser and computer toolsets in the Claude TypeScript SDK, `MyBrowser` and `MyDesktop` are driver classes you supply, along with `backend`, `display`, your `urlPolicy` for navigation and your `confirm` approval callable.

```typescript
const browser = new MyBrowser(backend, { urlPolicy });
const desktop = new MyDesktop(display, { confirm });
try {
  const runner = client.beta.messages.toolRunner({
    model: "claude-opus-5-6",
    max_tokens: 1024,
    tools: [browser, desktop],
    messages: [
      { role: "user", content: "Put the example.com heading into the open text editor." }
    ],
    stream: true,
    runToolsEagerly: true
  });
  for await (const stream of runner) {
    console.log(await stream.finalMessage());
  }
} finally {
  await Promise.all([browser.close(), desktop.close()]);
}
```

The `for await` loop reads each stream's final message, and `Promise.all` waits for both `close()` calls.